Typing the same background into every new conversation with an AI model is avoidable. A project, a set of saved instructions, or uploaded reference docs can hold that background so it doesn't have to be explained again. Not every task calls for it: some succeed from a cold start, and others aren't worth running until it is in place. The term that Claude Academy's AI Capabilities and Limitations course uses for this kind of setup is standing context.